The HTML dashboard that the International Rescue Committee (IRC) built with Claude for its Burkina Faso pilot is a very light file that can be sent to a health facility manager. The manager drags and drops the facility's local Excel file into it, with no connectivity needed. Kristy Crabtree of the IRC told Anthropic that many settings lack connectivity, which rules out a dashboard that requires the internet. Creating an HTML dashboard would normally have required engineers and been costly, she said, so the IRC "just wouldn't have gone down that road."